**Q: I've added resource reading to the CLI app from Claude Academy's "Introduction to Model Context Protocol". How do I pick a resource to try it out? Is there a list somewhere?**

There is, and the "@" character brings it up. Once resource reading is implemented, type "@" followed by a resource name in the course's CLI application. The application shows the available Model Context Protocol (MCP) resources in an autocomplete list. Use the arrow keys and space to select the one you want.

Resources are the pieces of information that an MCP server exposes for direct inclusion in prompts, so this is also how you test the feature. The content of the resource you select is included in your prompt to the AI model.